**Q: Has Claude's MCP connector gone GA on any model yet, or is it restricted to certain ones?**

It hasn't left beta: the MCP connector is in beta on every model. Model coverage isn't restricted on the Claude API, Claude Platform on AWS, or Claude Models on Google Cloud (Anthropic managed). On those three platforms, all models can use it through either of two products, the Messages API or Managed Agents, and both carry beta status.

The connector lets Claude call tools on remote Model Context Protocol (MCP) servers without you implementing an MCP client. Usage depends on the product. Messages API requests pass `mcp_servers` plus a matching `mcp_toolset` in `tools`, whereas Managed Agents declares the servers on the agent.